**Probe SDK Versioning and Compatibility: upgrade strategy**

"Probe SDK Versioning and Compatibility" is a reference file in the Zoom plugin, a partner-built Claude plugin for planning, building and debugging Zoom integrations, kept in Anthropic's knowledge-work-plugins GitHub repository. Its upgrade strategy for the Zoom Probe SDK is brief: use the plugin's standard upgrade workflow. The file links to that workflow with this relative path:

```
../../general/references/sdk-upgrade-workflow.md
```

Alongside the link, the reference gives its own list of Probe SDK compatibility risks and a safe upgrade checklist.